Staff at a brewery sign in to everything through a login service that lives only on the company network. The batch-tracking MCP server uses that service as its OAuth authorization server. The engineer has a Claude Enterprise MCP tunnel with a route for the batch tracker, and no route for the login service.

That combination changes how the connector gets added. When the OAuth authorization server is inside your network, or its source-IP allowlist blocks Anthropic, and it has no route on the tunnel, you follow the separate procedure to set up OAuth sign-in. It takes the place of the standard steps, in which an Owner adds a custom connector under **Organization settings > Connectors** with **Tunnel OAuth configuration** left off. Had the login service been given a route, a different case would apply, depending on whether split metadata is published.